**Q: Just installed Adspirer Marketing Analytics. I think `/setup` links my accounts and `/status` tells me what's linked. Correct?**

Correct, and each command does a little more. In the Adspirer Marketing Analytics plugin for Claude, `/setup` connects your ad platforms, Google Analytics 4 (GA4), Search Console and Tag Manager. It also lets you choose what to report on and gives you a first read-only look. The `/status` command shows which ad accounts, GA4 properties, Search Console sites and Tag Manager containers are connected. It additionally reports how much of your plan's usage is left.

```
/setup
/status
```